**Using SearchFit SEO with natural-language requests**

SearchFit SEO, a free search engine optimization (SEO) plugin for Claude Code, does not have to be driven through slash commands such as `/seo-check`. Its marketplace listing says that users can also ask naturally, and that the relevant skills will then activate automatically. The listing gives two sample requests:

```
audit example.com for SEO issues
```

```
create a content strategy for my blog
```